A strategy consultant comparing a retailer with rivals finds their share prices too far apart to plot together, and she also wants the companies ranked by valuation.

Two helpers in the S&P Global earnings-preview-beta report template (anthropics/financial-services repository) handle this. `createCompPerfChart` rebases each ticker to 100 by dividing every price by its first value. The company flagged `isSubject: true` gets a solid line of width 3, and competitors get dashed lines of width 1.5. `createPEChart` sorts companies by LTM P/E (last-twelve-months price-to-earnings) from highest to lowest into a horizontal bar chart (`indexAxis: 'y'`), with the subject in navy and peers in light blue:

```js
createPEChart('chart-pe-comp', [
  { label: 'COST', pe: 52.3, isSubject: false },
  { label: 'WMT', pe: 28.1, isSubject: true },
  { label: 'TGT', pe: 15.6, isSubject: false },
  { label: 'BJ', pe: 22.4, isSubject: false }
]);
```

These are the template's sample values, and input order does not matter.